**Settings that arrive after a work-account sign-in**

When a person signs in to Claude Desktop on third-party (3P) with a work account and the app downloads the settings meant for them, the organization is deploying through the Enterprise Admin Console. Anthropic hosts the configuration in this model, inside the organization's settings on claude.ai. An administrator who wants Anthropic-hosted settings delivered to each user at sign-in, instead of settings held on the device or on a bootstrap server, should look at the Enterprise Admin Console.